**Worked example: recording one tool-using run as a hillclimb trace**

Suppose an eval case with the id `revenue-07` asks an agent to chart quarterly revenue. The agent thinks, calls a plotting tool, receives a result and answers. The built-in adapter of the hillclimb eval report (state schema v2) reads `traces/revenue-07.json` directly as a `Turn[]` list, where a `Turn` is one entry of a transcript. The run becomes this file:

```json
[
  {"role": "system", "content": "You are a **finance** analyst."},
  {"role": "user", "content": "Chart revenue by quarter."},
  {"role": "assistant", "content": "I will plot the four quarters.",
   "thinking": "A bar chart suits four discrete periods."},
  {"role": "tool_call", "name": "plot_bars",
   "content": "{\n  \"column\": \"revenue\"\n}"},
  {"role": "tool_result", "content": "{\n  \"saved\": \"out/revenue.png\"\n}",
   "attachments": [{"kind": "image", "ref": "out/revenue.png"}]},
  {"role": "assistant", "content": "The chart is ready."}
]
```

All five permitted roles appear: `system`, `user`, `assistant`, `tool_call` and `tool_result`. The call to the plotting tool and its result are two separate entries in the list rather than parts of an assistant turn.

Every `content` value is a string. The system, user and assistant turns hold markdown, while the two tool turns hold pretty-printed arguments and a pretty-printed result.

Three optional fields carry the rest. `name` holds the tool name and applies to `tool_call` and `tool_result` turns. `thinking` holds the assistant's extended thinking, which the report presents as a collapsible block. `attachments` lists artifacts produced or consumed at that turn, so the generated plot is attached where it was created and renders below that turn's content. Its `ref` is a path relative to the flow root.